Kofi's TypeScript agent for an outdoor tour company already answers questions about today's weather and the forecast through a loop he wrote himself. Guides now want trail conditions as well, and he fears rebuilding the loop. A hand-written Claude API tool-use loop with several tools dispatches on the tool name, so the loop itself stays unchanged. Adding a tool takes two edits: a new entry in the `tools` array and a new case in the switch. `getTrailStatus` is his own function.

```typescript
tools.push({
  name: "get_trail_status",
  description: "Get the current open or closed status of a hiking trail.",
  input_schema: {
    type: "object",
    properties: {
      trail: { type: "string", description: "The trail to check" }
    },
    required: ["trail"]
  }
});

function runTool(name, input) {
  switch (name) {
    case "get_weather":
      return getWeather(input.city);
    case "get_forecast":
      return getForecast(input.city);
    case "get_trail_status":
      return getTrailStatus(input.trail);
  }
}
```